Ingrid, an analytics engineer, is frustrated. She built the correct table for subscription renewals and described it carefully, yet the company's AI agent answered a renewal question without ever touching it.

Anthropic's June 3, 2026 article on self-service data analytics with Claude has a term for this: "retrieval failure". The right information may be in the data model and properly annotated, but the analytics agent simply doesn't find it because the search space is so vast. Good annotation alone therefore doesn't rule the failure out. The authors list it alongside concept-to-entity ambiguity and data staleness as the three causes of an overwhelming majority of inaccurate responses. In Anthropic's agentic data stack, the layer aimed at retrieval failure is skills, which make sure the agent reliably finds the governed answer and uses it correctly.